**`session_id` and `api_key_id` on ListMemoryVersions**

`session_id` and `api_key_id` are filters that limit ListMemoryVersions to changes from one session or one API key. The endpoint lists the immutable per-mutation snapshots (memory versions) of a memory store in Claude Managed Agents (beta), newest first:

```
GET /v1/memory_stores/{memory_store_id}/memory_versions
```

Four other filters are available: `memory_id`, `operation`, `created_at_gte` and `created_at_lte`. The beta header for memory store endpoints is `agent-memory-2026-07-22`, which the SDK sets; adding `managed-agents-2026-04-01` to the same request returns a 400.